When an OpenTelemetry collector needs particular resource attributes to route or attribute telemetry, the Claude for Office add-in can merge them into the Resource of each span it sends. The attributes are comma-separated `key=value` pairs, written the same way as the standard `OTEL_RESOURCE_ATTRIBUTES` variable. An admin provides them per user in the bootstrap endpoint's JSON response, under the key `otlp_resource_attributes`.

```json
"otlp_resource_attributes": "team.name=platform,deployment.environment=prod"
```